An account manager in her first month at a software firm gets a technical question from a client and doubts that a newcomer could answer it. Anthropic's case study on Chronograph, a portfolio monitoring and analytics platform, describes someone in that position. Within two weeks of starting, a junior Client Management team member successfully explained Chronograph's GraphQL API to a client. The employee combined three things: client context from HubSpot MCP, internal documentation from Notion MCP, and Claude's understanding of GraphQL. MCP is the Model Context Protocol, which connects business systems to Claude. More broadly, Chronograph's Customer Success team maintains proactive client management at scale by bringing internal notes, email context, CRM data and product usage metadata into Claude's context windows.